**Data catalog entry: Claude Enterprise Analytics API**

**Provider:** Anthropic, for Claude Enterprise organizations.

**Location:** endpoints under `https://api.anthropic.com/v1/organizations/analytics/`.

**Request headers in cURL:** `x-api-key`, holding an Analytics API key (an Enterprise Admin API key from claude.ai with the `read:analytics` scope), and `anthropic-version`.

**Datasets**

| Dataset | Level | Contents |
| --- | --- | --- |
| User activity | Per user, daily | Metrics across Claude products, detailed below |
| Activity summaries | Organization | Daily, weekly and monthly active users, seat counts, pending invites |
| Project, skill and connector usage | Adoption breakdowns | Classic projects, the new projects experience, skills, connectors |
| Cost and usage reports | Per user and organization | Token usage and cost over time |

**User activity in detail.** Chat metrics cover conversations, messages, projects, files and artifacts. Claude Code metrics cover sessions, commits, pull requests, lines of code and tool actions. Chat and Cowork unified, which brings Cowork's features into claude.ai chat, contributes chat activity and Cowork sessions. Other Claude products are included as well.

**Plan conditions.** Engagement and adoption data does not depend on the plan, since every Enterprise plan has it. The cost and usage endpoints apply to usage-based Enterprise plans. An organization on a seat-based Enterprise plan sees usage credits only in them.

**Lifecycle.** The cost and usage endpoints (`usage_report`, `cost_report`, `user_usage_report`, `user_cost_report`) are legacy and still supported, and new integrations should use the Usage and Cost Analytics API. The other endpoints in this entry are not legacy.